**Q: Which Go type holds the actual passage text in a Claude search result block? My retriever hands me a plain `string` variable called `passage`.**

Wrap it in a slice of text block params. In the Anthropic Go SDK, `anthropic.SearchResultBlockParam` describes retrieved text that Claude can cite, and its `Content` field has the type `[]anthropic.TextBlockParam`. Each element's `Text` field holds the text. A literal element looks like `{Text: "Send the API key in the Authorization header."}`, and your variable fits in the same position:

```go
block := anthropic.ContentBlockParamUnion{OfSearchResult: &anthropic.SearchResultBlockParam{
    Source:    "https://docs.example.com/auth",
    Title:     "Authentication",
    Content:   []anthropic.TextBlockParam{{Text: passage}},
    Citations: anthropic.CitationsConfigParam{Enabled: anthropic.Bool(true)},
}}
```

The doubled braces are the slice literal on the outside and one `TextBlockParam` on the inside. Pass `block` to `anthropic.NewUserMessage` along with the user's question.